A product marketer at a payments startup opens a launch-week thread. A salesperson wants a plain-language handout for prospects, several people have piled on suggestions, and nobody agrees on what is needed.

Hema Thanki of Anthropic's product marketing team met a similar case, reported in Anthropic's August 28, 2026 article on Claude Tag, the product that lets people tag @Claude in Slack. During a feature launch, a sales rep asked for non-technical collateral explaining the feature to customers and prospects, and the thread grew past 15 messages. Instead of trying to clarify the ambiguity, she tagged Claude in the thread and asked for the one-pager. She went back and forth with Claude through four versions, and about 45 minutes after her first ask she shared a review-ready document with the feature's product lead for review.